The Claude API, Claude Platform on AWS, and Claude Models on Google Cloud (Anthropic managed) share the same support for web domain restrictions, which limit the hosts `web_search` and `web_fetch` reach by way of `allowed_domains` or `blocked_domains`. On all three platforms, the Messages API offers the feature with Available status, and Managed Agents offers it in Beta. Both APIs support it for all models. The Managed Agents route requires the `managed-agents-2026-04-01` beta header.